Claude Opus 5.5 working alone lost a large share of its quality at `low` effort on Anthropic's internal defect-search benchmark, run on Claude Managed Agents. Mean F1 was 0.850 at `high` ($236 USD per run) and 0.827 at `medium` ($200 USD), then 0.489 at `low` ($38 USD). Two lower-cost models at their default effort scored above that last figure: Claude Haiku 5.5 alone reached 0.577 for $25 USD, and Claude Sonnet 5.5 alone reached 0.760 for $103 USD.